**From searching to calling a tool in an MCP host**

A model working with a large Model Context Protocol (MCP) host can first search what is available, then pull the complete definition of a single candidate, and finally call that tool knowing its whole interface. Those steps are named catalog, inspect and execute, and together they form a common three-layer implementation of progressive discovery. Switching to embeddings or subagents for retrieval changes the mechanism used in the catalog layer, while the same layered principle continues to apply.